A freelance video editor who also tinkers with AI agents worries that installing a machine-wide network block on her Windows PC will interfere with her uploads and her browser.

With Anthropic Sandbox Runtime (srt), whose Windows support is alpha, it will not. The BLOCK filter that srt installs in the Windows Filtering Platform (WFP) is keyed on the `srt-sandbox` account alone, so no other process on the machine is restricted.

Matching on identity also sets the filter's limits. The filtering engine attributes a connect to the token that was in effect when its socket was created. A sandboxed thread that puts another token on itself before creating a socket is therefore not recognised as `srt-sandbox`. Traffic that a system service carries on the sandboxed process's behalf is not matched by these filters either.